`TOTAL_TOKEN_BUDGET` is an application-defined limit, not an API parameter, in the budget pattern for threshold compaction (Claude Messages API, beta `compact-2026-01-12`), which summarizes context at a token threshold. The client estimates cumulative usage as its count of compactions times the trigger value. When the estimate is equal to or above the limit, it adds a user message asking for a wrap-up. In Python:

```python
TRIGGER_THRESHOLD = 100_000
TOTAL_TOKEN_BUDGET = 3_000_000

if n_compactions * TRIGGER_THRESHOLD >= TOTAL_TOKEN_BUDGET:
    messages.append(
        {
            "role": "user",
            "content": "Please wrap up your current work and summarize the final state.",
        }
    )
```